**`tools=[desktop]`: passing a driver instance to the Python tool runner**

`tools=[desktop]` hands a computer toolset driver to `client.beta.messages.tool_runner` in the Claude Python SDK (beta). Here `MyDesktop` is your subclass of `BetaAbstractComputerToolset20260801`; since it implements `type` and `key`, its constructor requires `confirm`. `display` wraps your desktop and `ask_user()` is your function for asking a person. Open the driver in a `with` block and iterate over the runner:

```python
from anthropic import Anthropic

client = Anthropic()
with MyDesktop(
    display,
    confirm=lambda context: ask_user(f'Allow the "{context.member}" tool?'),
) as desktop:
    runner = client.beta.messages.tool_runner(
        model="claude-opus-5-6",
        max_tokens=1024,
        tools=[desktop],
        messages=[
            {"role": "user", "content": "Open the calculator and compute 17 * 23."}
        ],
    )
    for message in runner:
        print(message)
```